**Beekeepers want to know where the advice came from**

Members of a regional beekeeping association ask their Claude-based helper about this season's swarm reports and local hive practices, and they expect each answer to point to the bulletin it drew on.

Those three needs, current information, specialist knowledge and explicit citation of sources, are the ones for which retrieval augmented generation (RAG) is particularly useful. In RAG, relevant material is retrieved from an external knowledge base at runtime and passed into the model's context window along with the question.

Results hinge on two things. The first is the quality and relevance of the knowledge base, here the association's bulletin collection. The second is the quality and relevance of what actually gets retrieved for a given question. The developer should check both, since a good collection does little when the search step pulls the wrong bulletin.